A retired engineer texts questions to himself from his phone, and the assistant on his Mac answers in that same thread. He is curious how the software knows which addresses are his, and how it avoids mistaking its own answers for new questions.

In the iMessage channel plugin for Claude Code, the server finds the user's addresses at boot. It reads two fields, `message.account` and `chat.last_addressed_handle`, from `chat.db`, the Mac's Messages database. Messages from those addresses skip the access gate entirely.

The second puzzle exists because the engineer's input and the server's own replies both appear in `chat.db` as from-me. To tell them apart, the server keeps a 15-second window of text it recently sent and matches messages against that window.